**Q: I did the Python version of the MCP client tutorial and put my Anthropic key in a `.env` file. I assume the C# version wants the same file?**

It takes a different route. The C# tutorial for the Model Context Protocol (MCP) client keeps the Anthropic API key in .NET user secrets. From the `QuickstartClient` project folder, initialize user secrets and then set the key:

```bash
dotnet user-secrets init
dotnet user-secrets set "ANTHROPIC_API_KEY" "<your key here>"
```

Replace `<your key here>` with an API key from the Claude Console, and keep the secret's name as `ANTHROPIC_API_KEY`. The program loads user secrets into its configuration with `.AddUserSecrets<Program>()` and looks the key up under that exact name through `builder.Configuration["ANTHROPIC_API_KEY"]`.